**`onUserLeave` and `onSessionLeave` in the Zoom Video SDK for Windows**

`onUserLeave` and `onSessionLeave` are the two cleanup callbacks in the event-driven pattern of the Zoom plugin's `video-sdk/windows` skill. For each departing user, `onUserLeave` calls the helper `UnsubscribeFromUser`, which runs `canvas->unSubscribeWithView(videoWindow_)` and erases the user from `subscribedUsers_`, the map of users to canvases. `onSessionLeave` unsubscribes every tracked canvas and then clears that map. `videoWindow_` is the `HWND` where video is shown.

```cpp
void onSessionLeave() override {
    for (auto& pair : subscribedUsers_) {
        IZoomVideoSDKCanvas* canvas = pair.second;
        if (canvas) {
            canvas->unSubscribeWithView(videoWindow_);
        }
    }
    subscribedUsers_.clear();
}
```